`migration/inventory.tsv` is the gap inventory named in section 5 of the run1-toml Translation Rulebook (Python toml 0.10.2 to TypeScript) in anthropics/code-migration-kit-with-claude-code. Nullability and union-type contracts are "looked up, not decided": the translating agent reads them from this file. If a site is missing, the rulebook treats that as an inventory bug. The agent then flags it, applies the most conservative type, adds `TODO(port)` and keeps moving.